**Sizing the token limit for conversation summaries**

A Go developer maintains an incident-response assistant on Claude Opus 5.6. Outage threads run for hours, so the assistant relies on compaction (in beta) to summarize them. She needs a token limit large enough for those summaries.

The number depends on effort, the main control for how much the model thinks:

| Effort | Minimum limit | Also required |
| --- | --- | --- |
| `xhigh` or `max` | 64,000 | Stream the response |
| Other levels | 16,000 | |

The parameter is `max_tokens` in the Claude API. The Go and C# SDKs name it `MaxTokens`, while Java and PHP use `maxTokens`. Her assistant runs at `xhigh`, so she sets `MaxTokens` to 64,000 or higher and streams the response.